A print shop wants an agent to operate its layout software through screenshots. The workstations have large, dense monitors, and the developer needs to know how big an image the model can take before writing the capture code. The agent will use computer use on Claude Sonnet 5.

Computer use, available on Claude Sonnet 5 through the `computer_toolset_20260801` toolset and the `computer_20251124` tool version, works across resolutions and is not tied to one screen size. The ceiling is 2576px / 3.75MP, where MP means megapixels. The capture code should keep screenshots within that maximum, scaling them down when a monitor exceeds it. Sending the largest allowed image is optional: Anthropic's internal testing shows that 1080p images give a good balance between performance and cost on Claude Sonnet 5.